**Billing basis of programmatic tool calling**

Programmatic tool calling, the Claude API feature in which Claude's code invokes tools from a container, uses the same pricing as code execution. It needs that tool at version `code_execution_20260120` or later. Token counting follows a specific rule: the final code execution result and Claude's response count toward input/output token usage, while the tool results returned to programmatic calls are left out of that usage.